If a Messages API call on the Claude API began returning a 404 `not_found_error` after November 30, 2026, the model string is worth checking. Requests naming `claude-sonnet-4-5` or `claude-sonnet-4-5-20250929` fail because both IDs belong to Claude Sonnet 4.5, which was retired that day on Anthropic-operated platforms following a deprecation announced on September 30, 2026. Switching from one of those IDs to the other changes nothing. The fix is to migrate, and the recommended target is Claude Sonnet 5.6, `claude-sonnet-5-6`.